**Which teams did the export cover?**

Sanjay administers an organization with many workspaces. Someone registered a collector for only some of them, and he searches the setup record for a list of names without finding one.

In Anthropic's Compliance API feed (`GET /v1/compliance/activities`), `platform_telemetry_destination_created` records a new telemetry destination. Its optional `workspaces` object holds the scope `type` only:

- `"all"`: every workspace of the organization.
- `"include"`: the workspaces on the destination's list.
- `"exclude"`: every workspace but those on its list.

```json
"workspaces": { "type": "include" }
```

The list itself lives elsewhere. Workspaces put on it by the same request are recorded as separate workspace_added activities, of type `platform_telemetry_destination_workspace_added`, each with a `workspace_id`. Sanjay queries that type and matches on `telemetry_destination_id`. He reads the type first, because under `"exclude"` the listed workspaces are the ones left out.